**Q: We're a polyglot shop with hardly any Python. What do we install in each language to call Claude Platform on AWS?**

These are the SDK packages for Claude Platform on AWS, whose platform-specific client is in beta:

| Language | Package |
| --- | --- |
| TypeScript | `@anthropic-ai/aws-sdk` |
| C# | `Anthropic.Aws` |
| Go | `github.com/anthropics/anthropic-sdk-go/v2/aws` |
| Java | `com.anthropic:anthropic-java-aws` |
| PHP | `anthropic-ai/sdk` |
| Ruby | `anthropic` |
| Rust | `anthropic --features aws` |

If some services are migrating from Amazon Bedrock, the PHP and Ruby ones keep the package names they already have. The others move away from Bedrock-specific names. TypeScript, for example, goes from `@anthropic-ai/bedrock-sdk` to `@anthropic-ai/aws-sdk`, and Rust swaps the `bedrock` feature for `aws`. Any Python service would use `anthropic[aws]`.